An adopting request, in Claude API on-demand compaction (beta `compact-2026-09-04`), is the first request sent after the signed `compaction` summary block comes back. To build it, remove from the front of the history exactly the messages that the compaction request carried, then place the block first, as an `assistant` message of its own. The API also accepts the block as the first content block of the first kept message. The beta header goes on every request that carries the block.

```python
# Python: sent = the messages sent to the compaction request
history = [{"role": "assistant", "content": [compaction_block]}] + history[len(sent):]
```